Choosing between a host bot and a participant bot happens when the JWT token is generated, not through an argument to the bot itself. The Zoom plugin's Video SDK session-join example for Linux, in Anthropic's knowledge-work-plugins repository, writes the role into the token payload, with 1 for host and 0 for participant. Its Python helper `generate_video_sdk_jwt` creates a host token like this:

```python
jwt_token = generate_video_sdk_jwt(SDK_KEY, SDK_SECRET, SESSION_NAME, role_type=1)
```

Passing that token to `ZoomVideoSDKBot` makes it join as host. The JWT claim that carries the choice is `role_type`.